`maxEffort` caps the effort level that users can choose for one model in Claude Desktop on third-party (3P). It goes inside that model's object entry in `inferenceModels`, next to `name`, so the cap is set model by model:

```json
{
  "inferenceModels": [
    { "name": "claude-sonnet-5", "maxEffort": "high" },
    { "name": "claude-opus-5", "maxEffort": "high" }
  ]
}
```

With these entries, the **Effort** control offers low, medium, and high for both Claude Sonnet 5 and Claude Opus 5.